**Exercise: complete the agent definition (Claude Managed Agents, Python SDK)**

An agent should work on a GitHub repository with the built-in tools and the tools of the GitHub MCP server, and it should have no web tools. Fill in the four gaps.

```python
agent = client.beta.agents.create(
    name="GitHub Agent",
    model="claude-opus-5-6",
    mcp_servers=[{"type": "url", "name": "github", "url": GAP_A}],
    tools=[
        {
            "type": GAP_B,
            "default_config": {"enabled": True, "permission_policy": {"type": "auto"}},
            "configs": GAP_C,
        },
        GAP_D,
    ],
)
```

**Gap A** is `"https://api.githubcopilot.com/mcp/"`, the address of the GitHub MCP server. This entry declares the server under the name `github`.

**Gap B** is `"agent_toolset_20260401"`, the built-in toolset.

**Gap C** holds the exceptions to `default_config`, which leaves the toolset enabled under an `auto` permission policy:

```python
[
    {"name": "web_fetch", "enabled": False},
    {"name": "web_search", "enabled": False},
]
```

**Gap D** is `{"type": "mcp_toolset", "mcp_server_name": "github"}`. It pairs with the declaration in `mcp_servers`, and the shared name links the two. Once it is filled, a single `tools` list carries two toolsets side by side, one built in and one backed by the MCP server.

**Follow-up: why is there no gap for a token?** Credentials belong to session creation. In `client.beta.sessions.create`, the `vault_ids` list names a vault that stores the GitHub MCP OAuth credential, and a `github_repository` entry in `resources` carries the clone token in `authorization_token`. An answer that uses the clone token for the MCP server is wrong, since the two tokens serve separate purposes.